**A bucket ARN in place of an `estrg_` ID**

A value shaped like `arn:<partition>:s3:::<bucket_name>`, with `<partition>` set to the partition of the region where the bucket lives, can serve as the ID of an organization's storage bucket in the Claude API. Two conditions must both hold: the request goes through Claude Platform on AWS, and the storage has `provider_config.type` set to `aws`. Under those conditions the bucket ARN is the External Storage ID, replacing the ID that starts with `estrg_`, and it is what the beta Activate External Storage method expects as `external_storage_id`.